Quick replies in a gym-membership support bot come from Claude Haiku 4.5, and longer ones from Claude Sonnet 5.6. The vendor plans to host the bot on Amazon Bedrock (bedrock-runtime) or Claude Models on Google Cloud (Google managed) for a fitness chain that wants to hold its own safety data.

That plan has a gap. Enterprise Frontier Safeguards (EFS), which places eligible customers' safety data in a bucket that the vendor or customer holds, lists no Opus, Sonnet or Haiku model for customer traffic on those two platforms. Only Claude Fable 5.2, 5.1 and 5 appear there.

To keep both models, the vendor can use the Claude API or Claude Models on Google Cloud (Anthropic managed), which name specific Opus, Sonnet and Haiku models, these two included. Claude Platform on AWS lists "All models". EFS is in beta on the Messages API and needs Anthropic's approval.